# Questions and answers: getting artifact text out through the Compliance API

**Which Claude API endpoint gives me the content of an artifact version?**

Download artifact content, part of the Compliance API, does this job. It is provided so that an artifact version's content can be downloaded for compliance purposes.

**How much of the artifact version does the response include?**

All of its text. A request to `GET /v1/compliance/apps/artifacts/{artifact_version_id}/content` returns the full text content of the version named in the URL.

**Can I call it from a terminal?**

Yes, curl is enough. Set `ARTIFACT_VERSION_ID` to the ID of the version and `ANTHROPIC_COMPLIANCE_API_KEY` to your key, then run:

```bash
curl https://api.anthropic.com/v1/compliance/apps/artifacts/$ARTIFACT_VERSION_ID/content \
    -H 'anthropic-version: 2026-10-21' \
    -H "Authorization: Bearer $ANTHROPIC_COMPLIANCE_API_KEY"
```

The host is `api.anthropic.com`, the version ID sits inside the path, and two headers travel with the request.

**How does that command authenticate?**

It uses the `Authorization` header. The value is the word `Bearer`, a space, and the contents of `ANTHROPIC_COMPLIANCE_API_KEY`. Anthropic's published example for Download artifact content authenticates in exactly this way.

**Should I expect an `x-api-key` header in the example?**

No. The published example for this Compliance API endpoint sends `anthropic-version: 2026-10-21` and the bearer `Authorization` header, and `x-api-key` is absent from it. Someone copying the command as written has no `x-api-key` value to fill in.